**Q: All I have is a 0x wallet address, but the TRES platform settings mutation wants a numeric account ID. Where do I get that?**

Look it up with the `internalAccount` query of the TRES MCP GraphQL API, passing the wallet address as `identifier`. The tres-settings-management skill in the TRES Finance plugin uses this query whenever a user supplies an address:

```graphql
query {
  internalAccount(identifier: "0x...") {
    results {
      id
      name
      identifier
      parentPlatform
    }
  }
}
```

Replace `"0x..."` with the full address. The `id` returned under `results` is the TRES internal account ID, and it is the value to pass as `internalAccountId` in platform settings mutations.